Bridging an 8-minute gap on the 5-minute prompt cache took one extra Messages API call at the halfway mark. That call, 4 minutes after the write, produced no output, read the full cached 10,000-token system prompt, and added no cache write. Skipping it meant that the later request read nothing and rewrote the prefix, 12 times out of 12. Anthropic recorded this on October 20, 2026 for Claude Haiku 5.5, Claude Sonnet 5.5, Claude Opus 5.5, and Claude Fable 5.1. The midway request used `max_tokens: 0`.